**Which ripgrep does Claude Code use?**

*I've got ripgrep on my machine already. I assumed Claude Code just uses that one. Does it? If it doesn't, can I turn off whatever it's doing instead?*

Claude Code 1.0.84, released August 18, 2025, started using its own built-in ripgrep (the search tool) by default, so the assumption no longer matched the default from that version on. The same release provided an opt-out. To stop using the built-in ripgrep, set:

```
USE_BUILTIN_RIPGREP=0
```

Without that setting, 1.0.84 used the built-in copy. The value for opting out is `0`, and the name is written in capitals exactly as shown.